A platform engineer named Tomás has three items on his list for Claude Code: keep a record of which tools Claude uses, tidy prompts before they go out, and stop certain commands outright. He assumes that each needs a separate mechanism.

All three are jobs for a hook in a Claude Code mod. A hook is a function that runs on a named event, and it sits between that event and whatever Claude Code would otherwise do about it. From that position it can observe the event, rewrite it, or answer it itself. The choice comes down to how the hook treats its `next` argument, which calls the next handler:

```javascript
return next(e)                                // observe
return next({ ...e, text: e.text.trim() })    // rewrite a prompt
return { deny: 'Bash is turned off in this project. Use the file tools.' }  // answer
```

Passing `e` unchanged observes, passing a modified copy rewrites, and returning without `next` answers.